**`user_message_uuid` and `timestamp` on `SDKConversationResetMessage` (TypeScript Agent SDK)**

`user_message_uuid` and `timestamp` are optional fields on the Claude Agent SDK's `conversation_reset` message, and both require Claude Code v2.1.281 or later. `user_message_uuid` is the `uuid` of the user message that carried the `/clear`; use it to match the reset to that message. `timestamp` records when the reset happened, as an ISO 8601 string in UTC. Use it for display, not for ordering messages.

```typescript
user_message_uuid?: string;
timestamp?: string;
```